**Couldn't the TRES matcher just look up the wallet address I paid in my Xero contacts to find the vendor?**

The tres-invoice-bill-matching skill, in the TRES Finance plugin for Claude Code, tells Claude not to do that. Contact identifiers from QBO, Xero and NetSuite are internal IDs, never wallet addresses, so matching an on-chain recipient address to an ERP contact is ruled out. What works is naming the vendor or customer yourself. The skill passes that name as the `freeText` filter when searching `erpBills` or `erpInvoices`. It prefers `freeText` over the `vendor`/`customer` fields because, although some contact labels happen to resemble the vendor name in text, the schema has no "resembles" filter.